**Q: A vendor just sent over a data processing agreement and I've never reviewed one. What basics would Anthropic's legal plugin check first?**

The compliance-check skill in that plugin includes a DPA Review Checklist, meant for a Data Processing Agreement or Data Processing Addendum. It opens with five required elements under GDPR Article 28. The first is subject matter and duration, meaning a clearly defined scope and term of processing. Next is nature and purpose, a specific description of what processing will occur and why. Then come the type of personal data being processed and the categories of data subjects, that is, whose data it is. The last element is the controller's obligations and rights, covering its instructions and oversight rights.

The skill isn't legal advice, and it says qualified legal professionals should review compliance assessments.